A strict validator that rejects unfamiliar input is a poor fit for `GET /v1/compliance/activities`. The Activity Feed of the Claude Compliance API already produces hundreds of distinct activity types, and more can be added. To keep working through such additions, an integration lets records with an unrecognized `type` or `actor.type` flow onward and skips over extra fields. Handlers built on those two habits are described as forward-compatible.